**What's behind “do not belong to a permitted customer” when I run the Google Cloud command for linking my project in Anthropic's Verification Portal?**

That error comes from a domain-restricted sharing policy in your Google Cloud organization. A policy of this kind permits IAM grants only to members of your own organization, and the linking command is trying to grant a role to Anthropic's verifier service account. The same problem sometimes appears with different wording, “not in permitted organization”.

Keep timing in mind once your Google Cloud organization admins adjust the policy to allow the grant. The change can need as long as 15 minutes to take effect, so a command that fails right after the edit may simply have run too early.